`request_id` on a Python or Ruby SDK error object holds the request ID of a Claude API call that returned an error response. The request ID is the unique identifier that the API assigns to each response. The other SDKs spell the member differently:

| SDK | Member on the error |
| --- | --- |
| Python, Ruby | `request_id` |
| TypeScript | `requestID` |
| C#, Go | `RequestID` |
| Java | `requestId()` |
| PHP | `getRequestID()` |
| Rust | `request_id()` |